A session `budget` in Claude Managed Agents (beta) is a hard dollar limit on what that session may spend, and it is supplied when the session is created. Its amount is expressed in cents: "500" stands for $5, not $500. Once spending reaches the limit, the session pauses with `budget_reached`. Changing the budget or removing it lets the paused session resume.